After a late-night outage, an engineer at a ride-hailing company wants Claude to work with one more repository when it helps the people who get paged. Her usual script for editing Claude's configurations refuses this particular one.

The script uses the Claude Tag API, currently a beta for Claude Enterprise organizations only. The target is a Bundle, which holds instructions, repositories, plugins, credentials, and domain entries, and this one belongs to the organization's on-call setup. The API returns status `400`, the code `bundle_on_call`, and this message:

```text
bundle_id: the on-call bundle is edited in claude.ai
```

Adjusting the request body doesn't help, since the API refuses even a request that would change nothing on that Bundle. She makes the edit in claude.ai instead.